**Q: Claude Code diff panel: that's filed as a desktop app feature, right?**

No. Anthropic's changelog entry, titled "See your changes in a diff panel in Claude Code," lists its Surface as CLI, the command-line interface, and its Department as Engineering. The feature it describes is a panel that you open by toggling `/diff` in Claude Code's fullscreen mode. That panel sits beside the conversation and displays your uncommitted changes as Claude edits. CLI is the only surface that the entry names for the feature, and Engineering is the only department.